**"Weekday call briefs": an example Claude scheduled task**

Weekday call briefs is a sample scheduled task, a recurring request that Claude runs on weekdays at 7:30 AM. Its prompt reads:

```
Write a brief for each meeting on my calendar today with anyone outside my company. Say who is attending, how our last email thread ended, and which opportunities are open in Salesforce, and name the source of each point. Put the briefs in one doc. Don’t send or schedule anything.
```

The final line tells Claude to limit itself to preparing the briefs.